**Q: I assumed that after `/ship`, Claude Code keeps tending my PR until it merges, however long that takes. Right?**

No, there is a time limit. A watch, which is Claude's ongoing work on a pull request started by `/ship` or `/steward`, ends when seven days pass. It also ends when the pull request is merged or closed, or when PR Steward, the separate agent that an organization sets up, labels it.

Closing has an exception: a watch that can't see checks or comments can continue after you close the pull request. Failures can cut a watch short too. An error, a prompt that you declined, or a usage limit can each end it early, so a watch may be gone well before day seven.